The second of five browser calls in a turn has just failed in your executor, the code that performs Claude's browser actions. Calls three, four and five must not run, yet they cannot be ignored, because the Claude API rejects the next request if any call lacks an answer. For `browser_toolset_20260801`, describe the failure in the second call's `tool_result` and mark it `is_error: true`. Mark the three skipped calls `is_error: true` too, and give each this exact wording:

```text
Not executed: an earlier action in this turn failed.
```